To choose which model reads a corpus of contracts in Anthropic's Claude for Healthcare plugin, a user overrides the model for the reading passes. The recommended default, according to the README of the plugin's contracts skill, is the strongest model on hand. Citation checking is the same whichever one is picked, since any quote missing from the document gets refused regardless of the model that produced it. The override is the `--model` flag on the skill's sweep.